When deploying a Rust service that accepts Claude Managed Agents (beta) webhooks, the signing secret belongs in the service's environment. The SDK needs that secret to check each delivery's signature in `client.beta().webhooks().verify(&body, &headers)`, and it loads the value when the client is created with `Client::from_env()`. Set it before the service starts:

```sh
export ANTHROPIC_WEBHOOK_SIGNING_KEY="<your webhook signing secret>"
```

The variable's exact name is `ANTHROPIC_WEBHOOK_SIGNING_KEY`.